Scrolling up and down a tunnel's detail page in the Claude Console, a developer of a greenhouse irrigation dashboard hunts for the ID of the rule he chose ten minutes earlier. His deployment uses automatic credentials and asks for it.

He is looking on the wrong page. With MCP tunnels on Claude Platform (research preview), programmatic access uses a Workload Identity Federation rule, and that rule is org-level, not stored on the tunnel. Its **federation rule ID** (`fdrl_...`) is on the **Rules** tab of the Workload identity page, at `platform.claude.com/keys/workload-identity?tab=rules`.

Deploying the tunnel stack in this mode also requires the **organization ID**, a UUID shown on the Organization page at `platform.claude.com/settings/organization`. These two values join the tunnel ID (`tnl_...`) and tunnel domain, which every deployment needs and which do appear on the detail page.